The buyer-list skill in the Investment Banking plugin of anthropics/financial-services lists six trigger phrases: "buyer list", "buyer universe", "potential acquirers", "who would buy this", "strategic buyers" and "financial sponsors". Alongside the skill, the plugin provides a slash command that takes a company name and produces a strategic and financial buyer universe:

```
/buyer-list [company]
```